Carta Healthcare's system for clinical data abstraction incorporates patient-specific context at runtime so that Claude has a precise time boundary for each question. As Anthropic described it on April 8, 2026, the prompt for pre-procedure glucose specifies the procedure start time and asks for the most recent glucose before that moment. Pre-procedure weight follows the same logic. The weight must be documented before the procedure start time, so a weight recorded two days after the operation is inadmissible even when it is the most recent one in the record.